**Q: Concrete example of a financial firm's use for Claude Managed Agents?**

A: The example Anthropic gives is a Valuation Reviewer agent handling month-end reconciliation across a multi-hour close. It appears in the guide "Claude for the financial industry", which says financial services firms use Claude Managed Agents to run agents programmatically. Managed Agents is Anthropic's suite of composable APIs for cloud-hosted agents on the Claude Platform, where a firm builds an agent and Anthropic runs it as a cloud service. The guide's sample task reads: "Deploy our Valuation Reviewer agent as a managed service with scoped permissions and audit tracing."